The **Allow network egress** toggle, found under **Code execution** in **Organization settings > Capabilities**, covers two things: the virtual machine (VM) in which Cowork (local mode) in Claude Desktop runs shell commands, and code execution in Claude chat. It does not limit web search or connectors, because neither goes through the VM. An Owner who turns it off for Cowork therefore changes chat's code execution too.